Late in a sprint, the developer of a contract-bidding assistant for landscapers considers writing a throwaway debugging screen. It would show what the agent's session is doing and offer yes and no buttons when the agent wants to run a tool.

The Anthropic CLI, `ant`, already has this for Claude Managed Agents sessions:

```bash
ant beta:sessions connect
```

The command belongs to the CLI's `beta:sessions` group and opens an interactive session viewer. The viewer has keybindings, and it presents an allow/deny prompt for tool calls, which does the job of the planned buttons.

Adding the `--web` flag starts a local viewer instead. That viewer has its own rules about its URL and its lifetime, so the developer should check them before counting on the address staying usable.